The Common Room `watchlist` skill states that scores and CRM fields come back as current values with no history. It tells Claude never to present one of these values as old → new. A score or intent jump, or a change in an opportunity's stage or amount, is called a change only when a dated activity or signal within the reporting window shows it. In every other case the current value is shown as context.